Before quoting any number to a client, a senior partner at an advisory practice likes to know how old it is and what it covers. In Anthropic's Claude for Financial Advisors plugin, the sample output of the `/pre-meeting` skill answers this in a Data Note near the top.

The note lists each source with its as-of date. For the fictional Miller household, the CRM (client relationship system) and portfolio platform are as of 2026-09-25, meeting notes run through 8/02 and email through 9/25. The planning platform's plan was last updated 2026-05-14, and the portfolio analytics platform was run 2026-09-25.

Three more lines follow. The analytics subject was built from the day's holdings and saved as *Miller — Pre-Meeting 2026-09-25*. Figures were computed on $2.4M with nothing excluded. The reference is the assigned model 60/35/5, as of 2026-06-30.